**Two upgrades that can break a working request**

Adopting a newer Claude model and adopting a newer Claude API version each carry a risk for fields already in a request. The new model can refuse a field, while the new version can eliminate it for all models at once. Fields exposed to this are deprecated parameters: request parameters that Anthropic, from time to time, deprecates because they have stopped applying to current models. Before either upgrade, check requests for them. `top_p`, `top_k` and `temperature`, removed in version `2026-10-21`, are examples.